**Repricing a swap that received only one asset leg**

When a swap transaction has a single inflow, nothing needs to be split among several legs, and the inflow's fiat value is assigned outright. A one-outflow swap copies the outflow's value, and a many-outflow swap uses the sum of every outflow's value:

```
inflow.newFiatValue = sum(outflow.fiatValue for each outflow)
```

These are Cases 1 and 3 of the ASC 845 repricing logic in the tres-asc845-swap-reprice-skill, part of the TRES Finance plugin for Claude Code.